Three executives at a construction company work mostly from phones and tablets on job sites. Everyone else has moved to Claude Desktop on 3P, which routes inference through the company's cloud provider, and the operations director has drafted a notice to close the Claude Enterprise organization entirely.

Closing it would cut those executives off from the way they work, because Claude Desktop on 3P has no mobile app and no claude.ai web app. When some work has to stay on Claude Enterprise, the company should keep those seats and reduce the size of the organization instead of closing it. Users who need the Claude mobile apps are one such case. Work under an access program that the cloud provider doesn't support yet is another.